**Walkthrough: A Learner Reaches the Advanced Level of Anthropic's Prompt Engineering Interactive Tutorial**

Consider a developer who has finished Chapters 1 through 7 of Anthropic's Prompt Engineering Interactive Tutorial. Two numbered chapters remain, and both belong to the Advanced level: Chapter 8, Avoiding Hallucinations, and Chapter 9, Building Complex Prompts (Industry Use Cases).

She reads the Chapter 8 lesson and scrolls to the bottom, where she finds the "Example Playground". Every lesson in the tutorial has this area. She rewords one of the lesson's examples there and compares Claude's new response with the earlier one, which is the purpose of the playground: seeing how changing prompts can change Claude's responses. She then completes the chapter's exercises and checks her work against the answer key, a Google spreadsheet linked from the README.

Chapter 9 has several parts. She starts with "Complex Prompts from Scratch - Chatbot" and continues to "Complex Prompts for Legal Services". The next two parts are marked as exercises, one on complex prompts for financial services and one on complex prompts for coding. The chapter ends with "Congratulations & Next Steps".

The model that the tutorial was written to use is Claude 3 Haiku. The README presented it as Anthropic's smallest, fastest and cheapest model, and it ranked Claude 3 Sonnet and Claude 3 Opus above Haiku in intelligence, placing Opus highest.